A modeling lead dislikes chasing numbers across several workbooks. After the forecast is built, he asks where Claude is supposed to put the valuation calculations.

They go in the workbook that already exists. Task 3 (Valuation Analysis) of the initiating-coverage skill, in Anthropic's anthropics/financial-services repository, tells Claude not to create a separate Excel file. It should instead add tabs to the financial model from Task 2 (Financial Modeling):

```
[Company]_Financial_Model_[Date].xlsx
```

The stated reason is that this keeps all quantitative data in one place. The tabs to add are a DCF (discounted cash flow) tab with full calculations, a sensitivity analysis tab, a comps tab with peer data, a precedent transactions tab if applicable, and a valuation summary tab. Task 2 must be complete first, because Task 3 requires its model.